**For things like `Base64ImageSource`, should I be calling `new` and chaining setters, or is there a preferred way?**

Prefer the static `with` constructor. In the Anthropic PHP SDK, classes such as `Base64ImageSource` are value objects, and the recommended way to initialize one is `with` plus named parameters, as in `Base64ImageSource::with(data: 'U3RhaW5sZXNzIHJvY2tz', ...)`, where `...` stands for the remaining named arguments.

Your chaining style is supported as well, because the SDK provides builders. You instantiate the object and call a method for the field:

```php
(new Base64ImageSource())->withData('U3RhaW5sZXNzIHJvY2tz')
```

Both forms set the same `data` value, and `with` is the recommended one.